**How do I deploy Valuation Reviewer as a managed agent? Commands, please.**

Work from the template's own directory, `managed-agent-cookbooks/valuation-reviewer`, in anthropics/financial-services. Export two environment variables, `ANTHROPIC_API_KEY` and `PORTFOLIO_MCP_URL`, and then call the deploy script with the slug `valuation-reviewer`:

```bash
export ANTHROPIC_API_KEY=sk-ant-...
export PORTFOLIO_MCP_URL=...
../../scripts/deploy-managed-agent.sh valuation-reviewer
```

The `../../` path is relative to that directory, so the command as written assumes you are inside it. According to the cookbooks README, `deploy-managed-agent.sh` uploads skills, creates the leaf workers, and sends `POST /v1/agents` with the resolved config.